A security lead at a health insurer has a returned MacBook to reassign to a new hire. The previous owner used Claude Code in the terminal and in the Code tab of Claude Desktop under the company's HIPAA configuration on Claude Enterprise. Her account is already removed, and she ran `/logout` before leaving. The lead starts hunting through folders by hand, unsure when he has found everything.

Neither earlier step helped: removing a seat or account deletes nothing on the computer, and `/logout` doesn't delete session data either. Claude Code's retention sweep, its automatic cleanup of old data, runs only when someone starts Claude Code, so an idle laptop keeps its data. Even `claude purge` leaves places such as `~/.claude/jobs/` and `~/Library/Application Support/Claude`.

To remove all local session data when offboarding a developer, he can wipe the MacBook with the organization's device management tool before reassigning it.